A trusted brand that people love and return to is rare in AI and has to be earned, in the view of Anton Osika, who said having one is "not something that you magically achieve." He also holds that software should be about human emotions and about making products that really delight. That second conviction is where the name of his company, the app-building startup Lovable, comes from, as Anthropic's customer case study recounts.